Archiving, performed with `POST /v1/environments/{id}/archive`, puts a Claude Managed Agents (beta) environment into a read-only state. An environment is the container template named by `environment_id` at session creation. After the call, sessions that already exist continue, but new sessions cannot reference the archived environment. The state is terminal: no unarchive operation exists, so code that creates sessions needs a different `environment_id` from then on.